**`explanation` as the user feedback channel in moderation code**

`explanation` is the JSON field through which Anthropic's Python moderation examples for the Claude API provide feedback to users. In `moderate_message`, the prompt marks it optional, to be included only if there is a violation, and the code reads it from the parsed reply `assessment`:

```python
explanation = assessment.get("explanation") if contains_violation else None
```

When user input is blocked or a response is flagged, the feedback should be informative and constructive. It should help the user understand why the message was flagged and how to rephrase it appropriately.